Pyvar Arch Data Ingestion is a plugin listed in the Claude plugin marketplace on claude.com, where it carries the "Anthropic verified" label. Its listing gives a one-line description: "Arch: Polars lazy scan, PyArrow, Parquet, Arrow IPC, schema validation". According to that description, the plugin covers five topics: lazy scanning with Polars, PyArrow, Parquet, Arrow IPC, and the validation of schemas.